A support engineer is helping a customer's developer who wants to fetch an artifact through Anthropic's Compliance API and is unsure which identifier belongs in the URL. The developer also wants a way to look at an artifact's details without pulling its contents.

The artifact endpoints work at the level of a version, so the path parameter is `artifact_version_id`:

```
GET /v1/compliance/apps/artifacts/{artifact_version_id}
GET /v1/compliance/apps/artifacts/{artifact_version_id}/content
```

Get artifact metadata, the first call, returns metadata for one artifact version and leaves out the content body. Download artifact content, the second, downloads the content of that version for compliance purposes. The support engineer tells the developer to supply the identifier of the specific version in both cases, to use the shorter path for details alone, and to append `/content` when the content itself is wanted.